**Where older models went in Claude Code's model list**

Anyone looking for an older model in Claude Code 2.1.319 will not see it listed following the current models, as it was in earlier versions. That release gathered the older ones together beneath a single row. To reach them, open the `/model` picker and go to the row called "More models".